`// increment the counter` sits above a line that increments a counter, and the pull request for a two-line fix to a hotel's housekeeping app has five headings. The developer wonders whether each habit needs its own ban.

Left unsteered, Claude Fable 5 can elaborate beyond what a task needs, especially at higher effort settings. The patterns include surveying options it won't pursue, explaining root causes at length, producing heavily structured PR descriptions, and writing comments that narrate what the next line does. Separate bans are not required, since a short brevity instruction is as effective as listing each pattern. Such an instruction opens with "Lead with the outcome." and explains how to trim:

```text
The way to keep output short is to be selective about what you include (drop details that don't change what the reader would do next), not to compress the writing into fragments, abbreviations, arrow chains like A → B → fails, or jargon.
```